**List User Activity (Claude API)**

List User Activity is the Claude API analytics endpoint at `GET /v1/organizations/analytics/users`. It returns activity metrics for each user in an organization for a given day. The rows come back sorted by email address, and results are paged with cursors. The endpoint is available to organizations on a Claude Enterprise plan, and the API key that calls it needs the `read:analytics` scope.

```http
GET /v1/organizations/analytics/users?date=2026-03-02
```